**Recorded downloads of Plugins from personal plugin marketplaces**

The Compliance API activity feed can carry a record of downloads of Plugins from members' personal plugin marketplaces. Such a download fetches the `.zip` archive of one Plugin version through the Claude API's organization endpoints, using a GET request that names the Plugin in `{plugin_id}` and the version in `{version}`:

```
GET /v1/organizations/plugins/{plugin_id}/versions/{version}/content
```

The endpoint behind these recordable downloads is Download Plugin Version Archive.